**Finance is asking me to book next quarter's Claude API savings from the estimates in my cost review. Is that safe before we've shipped anything?**

Hold off on booking them. Expected savings computed before a change are planning figures: they tell you which cost levers (caching, batching, lower effort and so on) deserve attention and how they rank. A result exists only after validation, which means applying one change at a time on your own workload, measuring it against your eval if the project has one, and keeping or reverting it. Anthropic's published figures are directional too and carry no guarantee for your project. Give finance the estimates labeled as expected savings, and report the measured numbers once the validation runs finish. Those runs spend real API money, so get them approved first.